A user asked for input by a Model Context Protocol (MCP) server through elicitation might answer in days, in months, or never. Under the older workflow, the tool instance stayed in one server's memory for that unbounded time, and the exchange depended on an SSE stream that some environments could not sustain because they lack support for long-lived connections. Neither a shared storage layer nor stateful load balancing avoided these two costs, a point made in SEP-2322, the Final proposal created 2026-02-03.